Two administrators from different nonprofits compare their Claude settings for Slack over a call, and their screens don't match. One sees a single switch, while the other sees a differently named switch plus controls on every workspace and channel. Both pay for the Team plan.

Claude Tag, which runs `@Claude` in Slack, has two layouts. The usual Team layout has one switch, **Respond in channels**, on the **Slack** page. On the Enterprise plan, and in a Team organization whose Slack configuration can't be expressed as one on-or-off choice, the **Slack** page shows **Respond in all channels** instead. In that layout, each workspace and channel page has its own enable switch and its own **Claude Tag version** setting. The second nonprofit's configuration is of that kind; a channel switched off on its own page is one cause.